Can a tunnel suspected of compromise simply be switched back on? On Claude Platform, where MCP tunnels are in research preview, the recovery path archives that tunnel and builds a new one instead. The MCP servers behind it may also have issued OAuth tokens, and those need rotating too. Provisioning the fresh tunnel and rotating those tokens together make up the breach-response step named "Rotate downstream credentials." Claude Enterprise handles compromised tunnels with separate steps.